Aisha's recipe-planning app, built on the Claude API with Claude Sonnet 5.5, lets cooks go back and reword an earlier question. When that happens she wants the conversation to carry on without a failed request, and she wants to know that something was discarded.

Setting `thinking.block_binding.prefix_mismatch_behavior` to `"drop_block"` fits. It is a beta option that requires the `thinking-binding-controls-2026-08-01` header. Claude Sonnet 5.5 binds each thinking block (its reasoning) to the system prompt, `tools` array and earlier messages that produced it, so a reworded question makes later blocks stale. With `"drop_block"`, the API removes the stale block, where `"error"` would reject the request, and it reports the removal in `input_transformations`.

```python
thinking = {
    "type": "adaptive",
    "display": "summarized",
    "block_binding": {"prefix_mismatch_behavior": "drop_block"},
}
```

In the Python SDK this goes to `client.beta.messages.create` with `betas=["thinking-binding-controls-2026-08-01"]`. The cost is that Claude Sonnet 5.5 continues without the dropped reasoning.